**My agent consults the advisor several times in one long conversation. Is the transcript it reads cached, or do I have to ask for that?**

You have to ask. The advisor tool in the Claude Messages API (beta, header `advisor-tool-2026-03-01`) has a `caching` parameter that accepts an object or null. Its default is `null`, which means off. Supplying the object enables prompt caching for the advisor's own transcript across the calls made within a conversation. The advisor is the model that your request's main model consults, and it reads the transcript in a separate inference pass.

The object has `type` set to `"ephemeral"` and a `ttl` of either `"5m"` or `"1h"`:

```json
{
  "type": "advisor_20260301",
  "name": "advisor",
  "model": "claude-opus-5-6",
  "caching": {"type": "ephemeral", "ttl": "5m"}
}
```